The plan-zoom-integration skill in the partner-built Zoom plugin, from Anthropic's knowledge-work-plugins repository, lists four related skills: start, setup-zoom-oauth, build-zoom-meeting-app, and build-zoom-bot. A note near the top of its SKILL.md also sends readers to CONNECTORS.md if they see unfamiliar placeholders or need to check which tools are connected.